Textless stream events, empty `thinking_delta` events for example, are what the Claude API sends to keep a stream open during thinking. A `thinking_delta` is the event type that normally carries thinking text. These events matter for timeout logic: a client or proxy that measures the wait for text will not see them as progress. Such a component needs one of two changes, either resetting its timer whenever any event arrives or using a longer timeout.